**Compliance API (Claude for Government)**

The Compliance API in Claude for Government is a read-only HTTP endpoint. Security tools use it to pull a continuous feed of audit events covering administrative activity across an organization, including sign-ins, role changes, key creations and seat assignments. A typical setup is a scheduled job that polls the endpoint and forwards every event to a SIEM (security information and event management) platform, for example Splunk or Microsoft Sentinel, or to a log management system.